# Review notes on a team's Claude Tag cheat sheet

A colleague drafted tips for using Claude Tag, the feature that answers `@Claude` mentions in Slack. Four of them need corrections.

**Draft: "If `/invite @Claude` fails, you're stuck."**
The next step depends on the error. "You don't have permission to invite people to this channel" means that the channel or workspace limits who can add people. Use **Channel details** → **Agents & apps** (**Integrations** in some Slack versions) → **Add** → **Claude**, or ask someone who can add people. If Slack says that apps can't be added, the channel is a Slack Connect or guest-restricted one, so try an internal channel.

**Draft: "'Claude is disabled in this channel' means only this channel is off."**
Claude Tag may be off for the channel, its workspace, or the organization. The Claude admin, who manages the account at claude.ai, handles it, along with any notice starting "Claude is off in channels shared across your Slack workspaces".

**Draft: "If Claude says the legacy Claude in Slack bot is retired, mention it again."**
That notice means that the channel still uses the **Legacy (disabled)** version, and the Claude admin has to fix it.

**Draft: "No reply? Send `@Claude !restart`."**
Recommend `@Claude !status` in the same thread first. It returns a note visible only to the sender, saying whether Claude is still working and for how long, and the work continues undisturbed. After a reported disconnect, an @-mention in the thread makes Claude carry on without a restart. `!restart` archives the session and starts a fresh one that still reads the thread, but unfinished work is abandoned and can't be resumed. Reserve it for silence well beyond what the task needs. Restating the request in a new thread also works.